**Worked example: two weather lookups in MCP sampling**

This example follows a tool round trip in Model Context Protocol (MCP) sampling (`sampling/createMessage`). The types involved are deprecated as of protocol version 2026-07-28 (SEP-2577) and stay in the specification for at least twelve months.

First, the assistant asks for two tool calls. Each request is a `ToolUseContent` block, which needs `type: "tool_use"`, an `id`, the tool's `name`, and an `input` whose arguments conform to the tool's input schema. `_meta` is optional.

```json
{
  "role": "assistant",
  "content": [
    {"type": "tool_use", "id": "call_abc123", "name": "get_weather", "input": {"city": "Paris"}},
    {"type": "tool_use", "id": "call_def456", "name": "get_weather", "input": {"city": "London"}}
  ]
}
```

Next, the outcomes go back from the user to the assistant as `ToolResultContent` blocks. Such a block requires `type: "tool_result"`, `toolUseId` and `content`, and it may add `structuredContent`, `isError` and `_meta`. Both results fit in one `user` message, because a `SamplingMessage` accepts an array as its `content`:

```json
{
  "role": "user",
  "content": [
    {"type": "tool_result", "toolUseId": "call_abc123",
     "content": [{"type": "text", "text": "Weather in Paris: 18°C, partly cloudy"}]},
    {"type": "tool_result", "toolUseId": "call_def456",
     "content": [{"type": "text", "text": "Weather in London: 15°C, rainy"}]}
  ]
}
```

Both calls name `get_weather`, so the tool name cannot tell them apart. The unique `id` does that job, and every `toolUseId` MUST match the ID of a previous `ToolUseContent`.

Had any of these four blocks arrived with a `_meta` value, the client SHOULD preserve it when including the block in a later sampling request, since that enables caching optimizations.